**Analyst's notebook: explaining a thin week in a Claude Activity Feed timeline**

I pulled March events for our Claude Enterprise tenant from the Compliance API's Activity Feed (`GET /v1/compliance/activities`), using a key for the parent organization with `read:compliance_activities`. Any key with that scope can query the feed. The second week looked odd, and I learned that the parent's Compliance API had been off for those seven days.

**Observation 1: week one is intact.** Switching the Compliance API off deleted nothing that had already been recorded. It only stopped new activity from being recorded.

**Observation 2: the parent's ordinary events stop, then restart abruptly.** Recording resumed at the moment the Compliance API came back on, with no backfill of week two. Local session transcript capture, which applies to Claude Enterprise organizations like ours, restarted at that same point and has the same gap.

**Observation 3: Access Transparency events appear inside the gap.** We are enrolled in Access Transparency, and those events follow a different rule. They were being recorded all week while unreadable, and the Activity Feed returns them now that the Compliance API is on.

**Observation 4: one linked organization has its own events for the whole week.** It is a linked Claude Console organization with Enterprise Frontier Safeguards. The parent's switch-off left the Compliance API on for it, and a parent key can read its activities, earlier ones included, once the parent is enabled. Its members' sign-ins and group changes are missing for week two, because those activities belong to the parent.